**`replaceBuiltInOptions` in `modelPicker`**

`replaceBuiltInOptions` is a Boolean field of Claude Code's `modelPicker` setting (v2.1.242 or later), defaulting to `false`. When it is `true`, the `/model` picker shows only your listed rows, **Default**, and a row for the model the session is already using. It hides the built-in lineup, rows added for `availableModels` entries, models found by gateway discovery, and `ANTHROPIC_CUSTOM_MODEL_OPTION`. When it is off, your rows follow the built-in lineup, and a listed model that lineup already covers is skipped.

```json
{
  "modelPicker": {
    "options": [ { "model": "us.anthropic.claude-opus-4-8", "label": "Opus (production)" } ],
    "replaceBuiltInOptions": true
  }
}
```